When a key reads `GET /v1/organizations/me` without trouble but fails on a request to list an Anthropic organization's members, the key may be workspace-scoped. Keys of that kind work on no other endpoint of the Admin API, the organization management API at `/v1/organizations/*`. Swapping in an admin credential everywhere creates a different failure, since sending messages to Claude through the Messages API works neither with an `sk-ant-admin...` Admin API key nor with an OAuth token that has `org:admin` as its only scope.